**Q: Effort only matters when extended thinking is enabled, right? So a model sweep can drop the effort levels from its thinking-off runs?**

No. The sweep guide in the eval-audit-and-sweep skill, from Anthropic's "Picking the Right Model" workshop, treats the two as independent knobs and crosses them fully. It describes `output_config.effort` as a behavioural signal covering how proactively the model explores, gathers context and invests in thoroughness, and says it applies whether or not `thinking` is on. The thinking setting does a separate job: it toggles the extended-thinking block.

```
thinking: {"type": "adaptive"}
output_config: {"effort": ...}
```

For a model that supports both, every effort level therefore gets tested twice, once with thinking off and once with it on.